A security lead at a networking vendor has read too many reviews that say "probably reachable before login" without proof. He wants a list he can check and prioritize. The Early Reachability Audit, stage 2 of the attack-surface-analysis skill in the Claude Security plugin for Claude Code, is written to produce one.

It tells Claude to recover two things from the code itself: the authentication boundary, and the protocol state machine that describes how a session moves from one state to the next. Claude then compares the message ordering the code implements against the ordering that is required. Every reachability claim must be proven with a recorded trace, which gives the lead something concrete to follow. The result is a ranked audit inventory that separates code intended to be reachable early from code reachable early by accident.